**Reporting unverified work in an Anthropic Ruby SDK pull request**

If no cloud credentials or mock server were available, a pull request to the Anthropic Ruby SDK should say what went unverified and avoid suggesting that it passed. Behaviour changes get flagged as well. Beyond that, the description explains the problem, the change and the grounds for confidence: a test that failed and now passes, manual checks, and, for changes visible on the wire, how the sibling SDKs behave. Each PR holds a single logical change based on the current default branch, and pure formatting sits in a separate commit. These expectations are set out in the repository's CLAUDE.md.